With a review meeting an hour away, an estimator has to update a quote because the customer changed one requirement. The quickest route is to overwrite the bottom-line number by hand.

The `quote-build` skill in Anthropic's Claude for Manufacturing plugin rules that out under the heading "Re-derive, do not patch." When a parameter of a quote changes, the skill tells Claude to re-run the affected buildup lines, the individual lines that the total is built from, rather than adjusting the total. Claude then shows the diff against the prior revision.

The reason is that a change works through those lines: a new quantity re-amortizes setup, for example. Patching a total by hand loses that. It produces a quote whose cost-basis sheet no longer reconciles with its own front page, and that is exactly the document the estimator was going to defend to their manager.